Marco, a wedding photographer, knows where he is going but not what to drive. He has a shoot near Lake Tahoe with a lot of camera gear, and he would rather explain the trip in his own words than guess at vehicle categories.

The Turo plugin in the Claude marketplace is built around that kind of request. It searches Turo car rentals, and its listing says that users "just describe your plans and get tailored recommendations in seconds." The listing gives two examples of such needs: an SUV for Tahoe or a convertible for the coast. The speed and the tailoring are the listing's own claims.

With the plugin added to Claude, Marco describes his plans: a trip to Tahoe for which he wants an SUV with room for equipment. According to the listing, the vehicle recommendations he gets back are tailored to that description.